**`agent_id`, `scope_id` and `profile_id` in Claude Tag events**

`agent_id` holds the agent ID, which identifies a Slack channel or workspace, on the Activity Feed events `ccr_agent_created`, `ccr_agent_updated`, and `ccr_agent_deleted`. `scope_id` holds the agent ID on `ccr_agent_proxy_profile_bound` and `ccr_agent_proxy_profile_unbound`. `profile_id` holds the Claude Tag Bundle's `id` on the `ccr_agent_proxy_` events for profiles, credentials, and rules, except for some replaced secrets. The Claude Tag API is in beta and available to Claude Enterprise organizations only.